**Briefing: Spotify Ads by Markifact**

Spotify Ads by Markifact is a plugin listed in the Claude marketplace. Its purpose, as the listing puts it, is to "Create, manage and report on Spotify Ads in Claude." The component that does this work is called Markifact's Spotify Ads MCP, and the capabilities below are the ones the marketplace listing claims for it.

*Creating.* The Spotify Ads MCP builds at three levels: campaigns, ad sets and the ads themselves. Four ad formats are named for the ads it builds:

- audio
- video
- display
- carousel

*Managing.* Three areas of Spotify advertising fall under its management: budgets, targeting and audiences.

*Reporting.* The MCP also pulls reports, which covers the third of the plugin's stated purposes.

*The approval condition.* One rule applies to the creating and managing work. In the listing's words, "Every change waits for your approval." A new carousel ad, a revised budget or an adjustment to targeting is therefore held until the person using Claude approves it. The word "every" leaves no category of change out, so building a campaign and editing an audience are treated alike.

Taken together, the Claude marketplace entry describes Spotify Ads by Markifact as covering campaign building, ongoing management and reporting from within Claude, with the user approving each change.